**Q: I read a Claude Tag Bundle's plugins and found a deleted plugin plus something that isn't even a plugin ID. Is the response broken? Do I have to strip those out?**

The response is correct, and you can send those entries back unchanged. Get Bundle Plugins in the Claude Tag API (beta, Claude Enterprise only) returns everything the Bundle holds, with no pagination, and it doesn't show whether a plugin loads. Being listed is therefore no proof that a plugin works. The list can include:

- Plugins hidden from members after they were added
- Plugins that stopped loading because they were deleted, withheld by content scanning, or hidden with their marketplace
- Entries stored through claude.ai that aren't plugin IDs